Halfway through a provisioning job, a site reliability engineer's connection times out. She cannot tell whether the key and the host rule she was adding for Claude were saved, and she hesitates to run the calls twice.

For these two calls in the beta Claude Tag API, she can resend. Create Bundle Credential adds a credential to a Bundle, and Create Bundle Domain allows or blocks requests in sessions that can use it:

```
POST /v1/organizations/claude_tag/bundles/{bundle_id}/credentials
POST /v1/organizations/claude_tag/bundles/{bundle_id}/domains
```

Either request may be sent again after a timeout or a 5xx error. If the credential or the Bundle Domain was stored by the first attempt, the repeat returns 409. Her retry logic can therefore resend the same request and read a 409 on that retry as the expected reply when the earlier attempt had gone through.